**Q: If one of the platform pulls is slow, can the alts brief just come back partly done and fill in the rest later?**

No. The alts-brief skill in Anthropic's Claude for Financial Advisors plugin (GitHub repository anthropics/claude-for-financial-advisors) tells Claude to finish every platform read in the same turn and never to end that turn with a read outstanding: "a slower brief is the fallback, a half-built one never is." Two things don't count as outstanding. One is an `IDENTITY MISMATCH` return, which becomes a question to the advisor. The other is a Step 2 read, the pull of the household's liquid book, that hasn't been dispatched because Claude is waiting to hear which platform is the book of record. The skill also says no failure is fixed by dispatching the same read again.